**Q: Why is the commercial-legal plugin so strict about a missing price? A ballpark figure seems harmless to me.**

The concern is where the ballpark figure ends up. In Anthropic's commercial-legal plugin, dollar thresholds feed the decision about who approves a vendor agreement. The `vendor-agreement-review` skill therefore tells Claude: "Do NOT silently assume a value and then use the assumed value to drive routing." Its stated reason is that the assumption propagates into the approval call, "which is a place the review shouldn't be guessing." If you can't supply the Order Form value, the skill allows two open alternatives: state whether the deal is above or below the threshold, which the memo flags, or route to the higher approver.